Several agents at a retail chain call internal inventory services, and the network engineer worries that someone could slip between an agent and a service and pose as either one. In Anthropic's guide "Zero Trust for AI agents", the matching control is mutual TLS with certificate pinning. It is the service authentication capability for the Enterprise tier, the level the guide says most organizations with significant deployments should target. The implementation has three parts. The engineer requires validation of both the client certificate and the server certificate, so each side of a connection is checked. He pins the expected certificates, which the guide prescribes to prevent man-in-the-middle attacks. He also implements certificate transparency monitoring. Because each tier builds on the one before, this strengthens the Foundation tier's short-lived tokens and does not replace them.